A client that requests `file:///nonexistent.txt` from a Model Context Protocol (MCP) server, where no such resource exists, gets back a JSON-RPC error shaped like this:

```json
{"jsonrpc": "2.0", "id": 2, "error": {"code": -32602, "message": "Resource not found", "data": {"uri": "file:///nonexistent.txt"}}}
```

The number `-32602` is JSON-RPC's Invalid Params code, and `data.uri` repeats the address that could not be found. This response pattern is the one given in SEP-2164, a Final MCP proposal dated 2026-01-28. Protocol changes made after finalization appear in the current MCP specification and its changelog.